Removing the name from an External Storage in the Claude API takes a null, not an empty string. A string name must be at least 1 character long, which rules out `""`. The request goes to the beta Update External Storage endpoint, `POST /v1/organizations/external_storage/{external_storage_id}`, and the body that clears the name sets `display_name` to null, as in `-d '{"display_name": null}'` with curl.